`anthropic-version: 2026-10-21` is one of two headers in this cURL request for Security posture activities from the Compliance API Activity Feed. The other, `x-api-key`, holds the Compliance Access Key. Four URL-encoded query parameters follow: the activity type filter, the earliest `created_at` to read, oldest-first ordering and `limit=5000`.

```bash
curl --fail-with-body -sS -G \
  "https://api.anthropic.com/v1/compliance/activities" \
  -H "x-api-key: $ANTHROPIC_COMPLIANCE_ACCESS_KEY" \
  -H "anthropic-version: 2026-10-21" \
  --data-urlencode "activity_types[]=org_security_control_attestation_updated" \
  --data-urlencode "created_at.gte=2026-10-20T00:00:00Z" \
  --data-urlencode "order=asc" \
  --data-urlencode "limit=5000"
```